Executive leadership, as Anthropic's Enterprise AI Transformation Guide for Retail uses the term, covers the Chief Executive Officer, Chief Financial Officer, Chief Marketing Officer, Chief Operating Officer and Chief Merchandising Officer. The guide recommends that AI training for this group focus on strategic decision-making. That includes evaluating AI vendors, understanding competitive implications, assessing ROI (return on investment) in retail-specific terms, and balancing innovation with brand integrity.